**We want the lowest transcription delay from our Linux Zoom bot. My guess is that we should send audio to the transcription service as it comes in. Does the Zoom plugin's guide agree?**

It does. The Zoom plugin's Linux transcription bot guide recommends streaming meeting audio in real time for the best transcription latency. The bot it describes can feed either real-time or post-meeting transcription, and real-time streaming is its advice where latency is concerned.

In the guide's C++ example, each buffer goes to the transcription client (an `AssemblyAIClient`) inside the Meeting SDK's mixed audio callback:

```cpp
void onMixedAudioRawDataReceived(AudioRawData* data) override {
    uint32_t sample_rate = data->GetSampleRate();  // Typically 32000 Hz
    uint32_t channels = data->GetChannelNum();     // 1 (mono) or 2 (stereo)
    uint32_t buffer_len = data->GetBufferLen();
    char* buffer = data->GetBuffer();
    transcription_client.send_audio(buffer, buffer_len, sample_rate, channels);
}
```

The example client base64-encodes the PCM audio and sends it to AssemblyAI over a WebSocket.